**When the Linear connect form does not offer the plugin**

An admin filling in the Linear connect form in Claude Tag may or may not see an option to include the Linear plugin, the piece that tells Claude how to call the Linear API. Seeing the option means keeping its box selected is enough. Not seeing it means the plugin has to be added separately, and the place for that is the **Skills and plugins** tab in the Claude Tag settings.